How widely a key outage spreads depends on the operation. Deliveries, whatever the event type, fail for endpoints that hold a value encrypted with the key, and so do get and delete requests. Listing fails for everything as soon as a single endpoint holds such a value. Creating, updating, and replacing a signing secret usually fail across the board. This pattern applies to organization webhook endpoints on the Claude API (beta) while Anthropic can't use the customer-managed encryption key of the organization's default workspace.